No express or implied warranty comes with work contributed to the Anthropic SDK for Rust, with two exceptions: where applicable law requires one, or where one is agreed to in writing. Outside those cases a contributor gives no warranties or conditions of any kind, including but not limited to title, non-infringement, merchantability, or fitness for a particular purpose. This "AS IS" basis is set by section 6 (Support and Warranties) of the project's Individual Contributor License Agreement v2.2, the CLA.md file in anthropics/anthropic-sdk-rust.